Designing a bug-triage agent, Amara wants each report to carry a severity chosen from three fixed words, a nested location and a yes-or-no flag. She wonders whether she must flatten everything into strings and clean it up afterwards.

Flattening is unnecessary. Structured outputs in the Claude Agent SDK, which return JSON validated against a schema, support standard JSON Schema features: all basic types (object, array, string, number, boolean, null), `enum`, `const`, `required`, nested objects and `$ref` definitions. Her TypeScript schema can state the structure directly:

```typescript
const schema = {
  type: "object",
  properties: {
    severity: { type: "string", enum: ["low", "medium", "high"] },
    reproducible: { type: "boolean" },
    location: {
      type: "object",
      properties: { file: { type: "string" }, line: { type: "number" } }
    }
  },
  required: ["severity"]
};
```

She passes it to `query()` as `outputFormat: { type: "json_schema", schema }`. Some JSON Schema limitations apply, and schemas are validated as draft-07.